Inside each new release archive of self-hosted Claude Managed Agents, `kubernetes/sandbox/Dockerfile` serves as the point of comparison for teams that run their own sandbox image on Kubernetes. At every upgrade, set your Dockerfile beside the copy from the new archive and compare them, and only then rebuild and push your image. Skipping this leaves an outdated image, with which sessions can lack features or fail to start.